Claude for Small Business includes 43 workflows as of the update that brought it 27 new integrations. Anthropic's announcement of that update describes the workflows as taking Claude "from running the back office to growing the business." The company also says where their design came from: they were built around what owners asked for on the spring tour.